Sofia hands out tasks from the agent view in Claude Code and likes to write them across several lines: a goal, then constraints, then files to touch. She is unsure which key combination adds a line break in the dispatch input, the field where a task is typed, and which one sends the task off.

Claude Code 2.1.248 (August 27, 2026) changed these keys. In the agent view dispatch input, shift+enter was changed to insert a newline, matching how the regular prompt behaves. The combination that dispatches the task and attaches to it became ctrl+enter.

On 2.1.248 or later, Sofia types her goal, presses shift+enter before each new line, and finishes with ctrl+enter when she wants to dispatch and attach. Running `claude --version` tells her whether her install includes the change.